`clear_thinking_20251015`, when absent from a Claude API request, leaves these models keeping all prior thinking: Claude Opus 4.5 and later, Claude Sonnet 4.6 and later, Claude Haiku 5.5 and later, and all Fable and Mythos models. Older Opus, Sonnet and Haiku versions keep thinking for the turn in progress only. Since the default varies by model class, code spanning several classes should include this context editing strategy (beta) and give `keep` an explicit value.